Building the header of a sales briefing only from `company-profile.txt` would overlook where two of its inputs originate. In the S&P Global plugin's tear-sheet skill, forward guidance and EPS (earnings per share) data come from the earnings query, numbered Query 2, rather than from the profile query. For that reason the Sales / Business Development tear sheet reference directs Claude to draw on a second file as well when it populates the Company Header, namely `earnings.txt`.